**How many exits does a Claude Managed Agents event loop have?**

Two. A program following a session (a single run of an agent hosted by Anthropic) leaves its loop in either of these cases:

1. The session goes idle for any reason except `requires_action`. This shows up as `session.status_idle` with a different `stop_reason`.
2. The session is terminated.

Code written with only the idle case in mind is missing a branch. The event that announces the second case is `session.status_terminated`, and the correct response to it is to break.